A diagnosis with the right root cause can still be marked down from ✅ to ⚠️ in Anthropic's On-Call Kit. That happens if an evidence link fails to open to what it claims, or if someone who missed the whole incident would be puzzled by a noun, as with a bare delta, a chart-pattern name or a definite article lacking a referent in the message. The grader quotes the offending sentence, since the kit treats such failures as playbook bugs. These two tests, "links resolve" and the "fresh-reader test," are the hygiene boxes in `eval/replay.md`.